**I assume the dispatcher on the sandbox host needs my Anthropic API key in openshell-policy. Correct?**

It does not get it. In the openshell-policy design in anthropics/claude-quickstarts, your API credential, from `ant auth login` or `ANTHROPIC_API_KEY`, never reaches the sandbox host's dispatcher or any sandbox. Its holders are `ant apply`, the demo, `agentpolicy stop` and `agentpolicy resume`, and the reviewer service, which holds it in `claude` mode and so that its circuit breaker can interrupt sessions. With the credential, these parts can create agents and sessions on Claude Managed Agents, run reviewer sessions, interrupt sessions and free the work items of refused sessions.